**Q: I swapped accounts halfway through a Claude Code session, and the very next reply dragged and burned more tokens than usual. Is something broken?**

That is the expected result of changing accounts mid-session in Claude Code. On Claude Mythos 5.2, Claude Fable 5.2, Claude Sonnet 5.5, and Claude Haiku 5.5, thinking blocks (encrypted records of Claude's reasoning) can be read only by the account that created them or an account linked to it.

At the API level, thinking from an unlinked account is dropped and the request proceeds with no error. Switching accounts during a Claude Code session has the same effect: the next response is slower and uses more tokens.